The right testing request for Claude Code depends on where the code stands. With a feature not yet built, go test-first: `write tests for the password reset flow first, then implement it until they pass`. With a file that needs tests, send `write tests for app/parsers/feed.py, run them, and fix any failures`. With a coverage report in hand, use `read coverage/coverage-summary.json and add tests for the lowest-covered files until each is above 80%`. All three come from the Claude Code prompt library, and their paths and numbers are meant to be replaced with yours.